Keiko builds a support assistant for a bicycle shop. Her Claude API request connects the model to an inventory tool server under a label she chose, and the request is refused because of that label. She changes it in one spot, but the old label still appears elsewhere in the request.

The code she received is `mcp_server_name_invalid`, with HTTP status 400. The Claude API beta reference says the model does not accept the name of an MCP server that the request names, either in `mcp_servers` or in an `mcp_tool_use` block. Its fix is: "Rename the server everywhere the request names it, then retry."

Keiko therefore updates the name in `mcp_servers` and in every `mcp_tool_use` block that uses it, then sends the request again. The error's `details` field is a `BetaMCPServerNameInvalidErrorDetails` object with `error_code: "mcp_server_name_invalid"`.